The `/pre-meeting` skill in Anthropic's Claude for Financial Advisors plugin gives Claude three instructions about the client data it gathers for a review meeting. Claude is to watch for milestone triggers in that data. It is to treat all client data as confidential. And it is to include in the prep document only what is needed for the particular meeting being prepared.